A sec.gov URL looks like an SEC filing citation, yet an 8-K Exhibit 99.1 is an earnings press release and not a 10-K or 10-Q report. A writer agent cited such an exhibit for EVgo's net loss in a Claude Cookbook research brief (notebook default `claude-sonnet-5-5`; reruns will likely differ), and the draft came back for revision. The rejection happened because the rubric separated those document types, and without that line the work would have stopped a pass sooner with a weaker result. The check came from the grader agent in Outcomes, part of the Claude Managed Agents beta.